Most enterprises end up running more than one path to Claude on AWS, according to Anthropic. The paths in question are Claude Platform on AWS, Claude on Amazon Bedrock, Claude Enterprise in AWS Marketplace, and Claude Desktop on Amazon Bedrock. Viewers who want to learn which of them fits which workload, and to see Claude Code live on every one, are promised both in the on-demand webinar "Enterprise Transformation with Claude on AWS: Paths to Production".